**A prospect is on Anthropic's eligibility list but has no agreement directly with us. Being listed is enough for ZDR, isn't it?**

No. On the Claude models that the eligibility check covers, a direct agreement with your platform is required on either route to zero data retention (ZDR). Two groups of end customers are eligible: those with a direct agreement who are on Anthropic's eligibility list, and those with a direct agreement who meet criteria that Anthropic approved in writing. Don't start serving anyone else with ZDR. Your prospect has the listing but lacks the agreement, so it isn't eligible, and standard data retention applies to it on those models.